The charts exist somewhere. A developer at a running-coach app asked a hosted agent to plot each athlete's training load as image files, and the agent said that it was done. The app has no idea which folder holds them or how to find their names.

Claude Managed Agents has a fixed place for artifacts, the files a session (one run of the agent) produces. They land in `/mnt/session/outputs/`. Runtime code lists them with `files.list`, passing the session's ID as `scope_id`:

```
files.list({scope_id: session.id, ...})
```

Here `session` is the session created with `sessions.create()`, and the `...` stands for the call's other arguments. The developer can name `/mnt/session/outputs/` in the agent's system prompt as the place to save charts, then make this call once the event loop has ended and match the listed files to the athlete.